`mcp-proxy` is the name used for the container image, the Compose service and the Helm container of the proxy, Anthropic's routing component in MCP tunnels on Claude Platform (research preview). Configuration for that same component uses a different label, `mcp-gateway`. Inside the container, the config file is at:

```
/etc/mcp-gateway/config.yaml
```

In the Helm chart, its values carry the `gateway.config.*` prefix. The two names identify one component, not two.